**Motion in the Webflow plugin for Claude**

The Webflow plugin for Claude can add motion and interactivity to a page on a Webflow site. Its listing on the Claude marketplace files this under "Bring it to life." After the agent has added the motion, the user can fine-tune the result personally on a visual timeline, so the agent's version can still be adjusted by hand.